**Intake came back `no_bid`. Is the job dead in quote-build?**

Not automatically. The quote-build skill in Anthropic's Claude for Manufacturing plugin treats a `recommendation` of `no_bid` on the intake form as exactly that, a recommendation, and not a decision. Claude is told to proceed only if the estimator says to. When it does go ahead, it has to say so in the quote's assumptions, so the quote shows that it was built despite the no-bid recommendation. Without that instruction from the estimator, the skill does not have Claude proceed with the quote.